**Q: New to protein design here. I figured I can always get concentration from absorbance at 280 nm once the binder is expressed. Any catch?**

There is one. Absorbance at 280 nm (A280) is computed from tryptophan (Trp) and tyrosine (Tyr) content, and de novo helical designs often contain neither, in which case routine A280 concentration measurement does not work. The binder-gauntlet back-tests page notes that all 24 of its reference proteins have at least one Trp or Tyr; even the weakest absorber, the anti-HER2 DARPin, reaches 0.23 at 1 mg/ml. The page describes the problem as "trivial to design out at round one and a nuisance to discover at expression".